`usage.iterations` is where the summarization tokens show up in this example response to an on-demand compaction request, a beta Claude API call that returns a summary instead of a reply. The entry has `"type": "compaction"` and carries its own `input_tokens` and `output_tokens`, while the top-level counts are both 0. The model in the example is `claude-opus-5-6`:

```json
"usage": {
  "input_tokens": 0,
  "output_tokens": 0,
  "iterations": [{ "type": "compaction", "input_tokens": 144, "output_tokens": 276 }]
}
```